**Limited networking answers two risks**

Limited networking in Claude Managed Agents (beta) appears among the controls for two separate problems. The first is sandbox code misusing a credential, where it works alongside credentials kept in vaults and approvals for risky actions. The second is data leaving through an open network, as when a `bash` command posts a file to an outside host. For that risk its partner control is the `web_fetch` domain list. The risk is reduced in both cases, not eliminated.